Get Compliance Settings and Update Compliance Settings are a pair of beta Organization endpoints in the Claude API. They share one path and differ only in HTTP method. The `GET` request retrieves the organization's Compliance Settings, and the `POST` request updates them.

```
GET  /v1/organizations/compliance_settings
POST /v1/organizations/compliance_settings
```